**Another team runs our TLS-intercepting proxy, and I'm not comfortable with it seeing both tunnel tokens. Which inspection mode should I ask for on our Claude Enterprise MCP tunnel?**

Ask them to exempt the tunnel client. Inspecting all connections is only for a forward proxy that you trust with both the setup token and the connect token, so it's the wrong choice here. With the exemption, the connect token is hidden, and the proxy sees only the setup component's requests and its setup token.

Two costs come with it. First, two hostnames need an exemption from inspection. Second, Tenant Restrictions, the network-level access control feature, don't apply to the exempt connections, because those connections carry no Tenant Restrictions header.